**Q: Once a long Claude Managed Agents session compacts its history, is an API key that I wrote into an early message gone?**

Don't count on that. System prompts and user messages are stored in the session's event history, returned by `events.list()`, and included in compaction summaries. A key placed in either one is durably persisted and readable via the API for the life of the session.

Keep secrets out of prompts and messages altogether. In a cloud environment, first check a vault `environment_variable` credential, which shows the agent's shell a placeholder and substitutes the real secret at egress (not yet supported in self-hosted sandboxes). Where that doesn't fit, declare a custom tool and have your own process make the authenticated call.